**A friend messaged my Claude Code Discord bot and got a short code back instead of an answer. What is it, and what do I do with it?**

Your friend hit `pairing`, the default DM policy of the Claude Code Discord plugin. An unknown sender receives a 6-character code, and the message they sent is dropped. You decide from your assistant session, using the code they received (`a4f91c` in this example):

```
/discord:access pair a4f91c
/discord:access deny a4f91c
```

The `pair` command approves the sender, adds them to `allowFrom` (the list of users allowed to DM the bot) and sends a confirmation on Discord. From then on their messages pass through. The `deny` command throws away the pending code, and the sender is not notified.